Which configuration scored best on Anthropic's internal 370-task agentic-coding benchmark, and at what price? The top reported figure was 93.5%, at $5.39 USD per attempt. A cheaper result of 91.1%, at $4.11 USD per attempt, came from Claude Opus 5.5 running without an advisor model at `xhigh` effort. Both were measured with a single attempt at each task. The 93.5% belongs to Claude Fable 5.2, also without an advisor, at `high` effort.